A construction project coordinator asked Claude to write up next week's plan for a site crew, and the draft missed a change of schedule. The change had been agreed aloud in a Tuesday meeting, and he had never mentioned it in his request. He wonders how to get work from Claude that reflects what his team actually settled on.

The Meeting.ai listing in the Claude marketplace addresses this gap. It claims that, with meeting notes as context, Claude can get things done accurately from what was decided in the user's meetings. The decisions are in the notes, so Claude has them to work from. To set this up, the coordinator connects Claude with his Meeting.ai account, which opens his meeting summaries, transcripts and visual notes to Claude. He can then make a request such as "Summarize the decisions and action items from my last meeting".